**Q: A colleague told me Cowork's telemetry never has email addresses in it. We're on a first-party deployment. Is that right?**

Not for your setup. On first-party Cowork deployments, `user.email` is included in the attributes of OpenTelemetry events. If that is a concern, configure your telemetry backend to filter or redact the attribute.

Your colleague may be thinking of third-party deployments, where `user.email` is absent and the export identifies users with the `enduser.id` resource attribute. The email attribute only reaches your collector if events are being exported in the first place, and Cowork exports them only when an admin configures the OTLP endpoint. Monitoring is available on Team and Enterprise plans.